**Strict playback mode**

Strict is one of three playback modes that Anthropic describes for recorded computer use demonstrations in "Best practices for computer and browser use with Claude" (May 13, 2026); the others are Adaptive and Goal-oriented. A playback mode is a strictness setting placed in the context prompt. Under Strict, Claude is told to follow the recorded steps exactly, and to stop and report if the UI has changed too much. Anthropic says the mode is good for compliance-sensitive workflows where the exact sequence matters.